**Uploads, stream aggregation and handlers: C# client timeline**

Uploading through the Anthropic C# SDK took shape in two steps: multipart form data support arrived on 2026-01-06 in version 12.1.0, and the upload endpoint was enabled on 2026-02-12 in version 12.5.0. The February release also introduced streaming aggregators, while the January one also introduced `EnvironmentUrl`. Handlers gained first class support in the client on 2026-06-05, with version 12.25.0.